**Restricting a key that's already in use**

*Our AWS KMS key has been encrypting Claude data for a while, and now we'd like to limit which workspaces can use it. My understanding is that swapping out the one policy statement covers it. Correct?*

For your key, that swap is only part of the change. Limiting an AWS KMS customer-managed encryption key (CMEK) to specific Claude workspaces means replacing the `AllowAnthropicCMEKCrypto` statement with a version that lists your Anthropic organization ID and the compartment ID, a workspace identifier, of every workspace that uses the key. A key that already protects data needs one more key policy statement on top of that replacement. Since yours does, plan for both edits: the replaced `AllowAnthropicCMEKCrypto` statement and the additional statement.